`ffmpeg` is the tool that the Zoom plugin's Video SDK Linux guide, in the anthropics/knowledge-work-plugins repository, uses to turn captured raw audio into an MP3. The Zoom Video SDK for Linux delivers that audio as 16-bit PCM. The guide's command reads it from `output.pcm` with the options `-f s16le` and `-ar 32000`, and writes `output.mp3`:

```bash
ffmpeg -f s16le -ar 32000 -i output.pcm output.mp3
```